To find the Claude Managed Agents memory stores (public beta collections of cross-session text) that were made within a certain period, a developer sets a lower bound on creation time with `created_at_gte` and an upper bound with `created_at_lte`. Whether archived stores appear is governed by `include_archived`. These three filters belong to `list`, which sits beside `retrieve`, `update`, `delete` and the irreversible `archive` among the operations available on a store after it has been created.